**`warn` rules for an allowed version**

`warn` in a plugin version's `content_scan` lets the version reach members, and that holds when the Claude Enterprise Plugins API reports `warn` for a failed scan that was allowed in claude.ai. For as long as that report lasts, the version can be served and can be set as the served version. When the version stops being allowed, the API returns the verdict of its newest completed scan. If that verdict is `fail` or `unknown` and the version is being served, it is withheld from members.